On Claude Platform on AWS, the sample curl call that retrieves a vault of agent credentials (beta) passes the session token and the workspace ID as headers. The value `$AWS_SESSION_TOKEN` goes in `x-amz-security-token`, and `$ANTHROPIC_AWS_WORKSPACE_ID` goes in `anthropic-workspace-id`. Two more headers complete the set for this Claude Managed Agents request to `/v1/vaults/$VAULT_ID`: `anthropic-version: 2026-10-21` and `anthropic-beta: managed-agents-2026-04-01`.